An existing commercial agreement applies to a customer's Claude Code usage unless the customer and Anthropic have mutually agreed otherwise. This is true for first-party (1P) access, meaning the Claude API used directly, and for third-party (3P) access through Amazon Bedrock or Google Cloud's Agent Platform. Whichever platform Claude Code is accessed through, Anthropic's standard terms continue to govern it.